One AI tool, one set of settings, every job: that is how Kwame has run things at his print shop. He uses the same setup to brainstorm window-sign slogans and to examine a spreadsheet containing his proprietary pricing.

Claude Academy's AI Fluency for Small Businesses course advises matching the tool to the task. The rule is that higher-sensitivity data needs stricter privacy settings. It matters because some AI tools use your inputs to train future models, so the setup that suits one job may not suit another.

To apply it, Kwame judges how sensitive the data is before each task. Slogan ideas reveal little about his business. The pricing spreadsheet holds details he wouldn't want outside the shop, so for that job he checks the tool's data handling policy and uses stricter privacy settings.